**Worth adopting for a report generator?**

*Half our Claude API traffic is short Q&A, and the other half is very long reports. Where do Resumable Messages pay off?*

On the reports. Resumable Messages (beta) let one assistant turn pause and finish in a later request, using a resumption token. Three situations call for them: a turn needs more output than one request allows, a turn needs more time than one request allows, or long responses keep stopping in the middle of a sentence or a tool call. Your long reports could meet any of these. The short Q&A traffic is a different case, because the feature is intended for long responses, and a short response might come back without any resumption token.